The PDF.net plugin for Claude provides 20 tools, each a named operation shown in its Claude marketplace listing. Six of them create or transform PDFs:

- `generate_pdf_document`
- `merge_pdf_documents`
- `split_pdf_document`
- `compress_pdf_document`
- `convert_pdf_document`
- `copy_pdf_document`

Of these six names, only `merge_pdf_documents` ends in the plural. According to the listing, the plugin merges up to 20 PDFs, splits by page range, and converts to Word, Excel or PowerPoint.